**Q: I work on ad revenue for our video team. Does the Brightcove connection for Claude have anything for ad performance, and what are the tools called?**

A: It does. The Brightcove MCP server, which links Claude to a Brightcove account, includes a group of ad insights tools whose names begin with `ad_insights_`. Among those named in its Claude marketplace listing are:

- `ad_insights_get_key_metrics`
- `ad_insights_get_attention_index`
- `ad_insights_get_ad_placement_rate`
- `ad_insights_get_impact_chart`
- `ad_insights_list_milestones`

The listing also names an account tool, `accounts_list_user_accounts`. These are a small part of the roughly 460 tools that the server exposes across the Brightcove platform, and each one runs under your Brightcove account's permissions.